**Pitfall: a location the user never gave**

A user types "What's the weather?" and names no place, yet the weather lookup runs for New York in Fahrenheit. This can happen in the Claude API when a `get_weather` tool has a required `location` parameter. Claude might guess the missing input, and the Claude Sonnet family as a whole, not one named version, is the particular case. Such guessing isn't guaranteed, especially for less capable models and more ambiguous prompts. The guessed values arrive in the `input` field of the `tool_use` block, Claude's structured tool call:

```json
{ "location": "New York, NY", "unit": "fahrenheit" }
```